**Which feature does this header value belong to?**

A developer reviewing an integration may come across the following beta header value:

```
managed-agents-2026-04-01
```

It identifies a feature that is in beta on Amazon Bedrock, on Claude Models on Google Cloud (Anthropic managed), on Claude Platform on AWS, and on the Claude API. The status is the same across all four of those platforms. The feature that uses this header is Claude Managed Agents.